A skeptical reviewer opens a published experiment write-up, finds no scores in it, and wonders what else was altered after the fact. The write-up is the README of the as-tool example run in anthropics/single-agent-loop-kit, in which the support-desk example's `diagnostics` subagent was called as a tool.

According to that README, one edit was made after the run: the measured results and the findings drawn from them were removed from the write-up and from `plan/PLAN.md`. The results, traces, `run.json` files and diff are as the run left them, and the kit's `compare.py` script prints the results from them.

The grades were also rechecked. On 2026-10-09 all 84 scored rows were regraded from their traces with the grader as it stood that day, which is stricter about extra writes than the one the run used. Every grade came out the same.